**scib-metrics `Benchmarker` in the scvi-tools skill**

`Benchmarker` is a class in `scib_metrics.benchmark`, part of the `scib-metrics` package. The scvi-tools skill in Anthropic's bio-research plugin (knowledge-work-plugins repository) uses it to measure single-cell RNA-seq integration quality quantitatively. It receives the AnnData object, the batch key, the cell type label key, and the keys of the embeddings to compare: PCA, scVI and scANVI. Calling `benchmark()` runs the evaluation, and `plot_results_table()` displays the results.

```python
# pip install scib-metrics

from scib_metrics.benchmark import Benchmarker

bm = Benchmarker(
    adata,
    batch_key="batch",
    label_key="cell_type",
    embedding_obsm_keys=["X_pca", "X_scVI", "X_scANVI"]
)

bm.benchmark()
bm.plot_results_table()
```